**`input` escaping differs from Claude Opus 4.5 and 4.1**

A tool call's `input` (C# and Go: `Input`) holds the parameters the model sends to the tool. Claude Opus 5.6 might escape Unicode characters or forward slashes in it differently from Claude Opus 4.5 and Claude Opus 4.1, so read it with a standard JSON parser. Python's `json` module shows why that works, decoding both spellings to one value:

```python
import json

assert json.loads('{"path": "a\\/b"}') == json.loads('{"path": "a/b"}')
```